Having utilities in PATH is what separates two similarly named bash executables in the Windows fix for Claude Code's Ralph Loop plugin. Raw MinGW bash, at `Git/usr/bin/bash.exe`, lacks utilities in PATH, so the plugin's README says not to use it for the Stop hook. The wrapper with the proper PATH is `Git/bin/bash.exe`, and it is the one that appears in the workaround:

```json
"command": "\"C:/Program Files/Git/bin/bash.exe\" ${CLAUDE_PLUGIN_ROOT}/hooks/stop-hook.sh"
```